A landscaper is deciding which lapsed clients to contact first. One of them booked only a small hedge trim, posted a bad review afterward, and has not been in touch since. By spending alone, that client would sit near the bottom.

The review-reputation skill in Anthropic's Small Business plugin normally has Claude rank quiet customers by past value, after measuring each one against their own median order interval. It makes one exception. Anyone who left a bad review and then went quiet goes at the top of the quiet-customer list regardless of value. The skill's gotchas file gives the reason in a few words: "they said what was wrong and left anyway." The hedge-trim client therefore appears above larger accounts that went quiet without leaving a bad review.